**I'm new to the Claude Code Analytics API. Is `num_sessions` how many prompts someone sent? And is `lines_of_code` a net figure?**

Neither reading is right. `core_metrics.num_sessions` counts distinct Claude Code sessions initiated by the actor, meaning the user or API key on that record. `core_metrics.lines_of_code` is an object with two separate totals, `added` and `removed`, each covering lines that Claude Code changed across all files.

```json
"core_metrics": {
  "num_sessions": 5,
  "lines_of_code": {
    "added": 1543,
    "removed": 892
  }
}
```

This trimmed record shows 5 sessions, with 1543 lines added and 892 removed. If you want a net change, subtract yourself: 1543 − 892 = 651. For an actor's whole day, add these values over all of its records.